The Claude for Manufacturing `onboarding` skill warns Claude not to assume that a connector follows its standard schema. What matters is what the connector returns for the account being set up. The skill singles out Oracle NetSuite as heavily customised per customer, so Claude is to read back to the user the record types, along with a sample of the fields, that actually came through in the test.